**Approving mailbox access for a whole organization**

To let everyone in a Microsoft 365 tenant use the mailbox features of the Claude for Outlook add-in, one administrator visits one URL and chooses Accept. That person must hold the Cloud Application Administrator or Global Administrator role, and the browser must be signed in to the tenant. The URL is the Microsoft Graph admin consent link:

```
https://login.microsoftonline.com/organizations/v2.0/adminconsent?client_id=c2995f31-11e7-4882-b7a7-ef9def0a0266&scope=https://graph.microsoft.com/Mail.ReadWrite%20https://graph.microsoft.com/Calendars.Read%20https://graph.microsoft.com/User.Read%20offline_access&redirect_uri=https://pivot.claude.ai/auth/callback
```